**Daily brief offer in Claude Tag**

The daily brief offer can appear in Claude Tag's greeting the first time a Slack member without a Claude account opens Claude's DM. It proposes a short brief each morning and a wrap at the end of each day, with **Start** and **No thanks** buttons. **Start** sets up two scheduled messages that read Slack only and bill to your organization inside the per-member DM limits, and it starts the member's 7 days if they haven't started. **No thanks** sets up nothing and starts nothing, though a message the member sends Claude later starts the 7 days.